Avishay Bikowsky, Product Manager at Qodo, described the company's core goal as being "to eliminate the speed-quality tradeoff in software development." Qodo uses Claude to review, test and validate code. Speaking in Anthropic's customer story on Qodo, Bikowsky explained that as agentic coding tools grew popular, Qodo saw a growing risk: much of the code those tools produced wasn't being properly reviewed, tested or aligned with architectural standards.